**What are all the ways to get a credential into the Anthropic Java client, and what do I see if I forget?**

Forget it entirely and the Claude API answers with a 401 error. With the Anthropic Java SDK, you can supply the credential or let the client find it:

- `apiKey()` takes a Developer API key.
- `authToken()` takes an access token, for example one that federation issues.
- `fromEnv()` can pick up a credential from a CLI sign-in or from Workload Identity Federation, and then neither of those two options has to be set.

Passing a key yourself looks like this:

```java
AnthropicClient client = AnthropicOkHttpClient.builder()
    .apiKey("my-anthropic-api-key")
    .build();
```

Leaving the lookup to the SDK takes one line: `AnthropicOkHttpClient.fromEnv()`.